**Q: We're planning a C# wrapper around the Claude API and want as few beta calls as possible. Of the features we might use, which ones force us onto `client.Beta.Messages`?**

From this group of features, three do: the advisor tool, context editing and task budgets. Those go through `client.Beta.Messages.*` and take types from `Anthropic.Models.Beta.Messages`.

The following are non-beta in the Claude API C# SDK and use `client.Messages.*` with the non-beta types:

- user profiles, Agent Skills and cache diagnostics
- the memory tool, programmatic tool calling, tool search and web search
- vision, citations and search results
- mid-conversation system messages
- request and response headers

Both `Anthropic.Models.Messages` and `Anthropic.Models.Beta.Messages` define a `MessageCreateParams`, so each wrapper method has to build the one that matches the client path it calls.